`srt-proxy`, the HTTP proxy that Anthropic's Sandbox Runtime can run on its own, closes idle CONNECT tunnels. A tunnel counts as idle here when it carries no request and has nothing queued for its client. The proxy closes such a tunnel 10 seconds after its ClientHello, the client's opening TLS message, or 6 seconds after its last response. The 6 seconds come from `Keep-Alive: timeout=5` plus 1 second.